**Questions and Answers: The Prospect-Intake "What to Expect" Document**

*Where is the template kept?*
It belongs to the prospect-intake skill of Claude for Financial Advisors, Anthropic's plugin of advisor workflows for Claude Cowork. In the GitHub repository anthropics/claude-for-financial-advisors, the path is `skills/prospect-intake/templates/what-to-expect-template.md`.

*What appears at the top of the document?*
The title is "What to Expect — [Prospect Name]", where the bracketed field takes the name of the prospect, or potential client. A header line underneath gives two items: the date the document was prepared and the name of the advisor.

*How is the body organized?*
There are three sections, numbered 1 to 3. Section 1 is "What We Received," section 2 is "What Happens Next," and section 3 is "Who You'll Hear From, and When."

*What does the prospect learn from the last section?*
Section 3 names a point of contact and states a timeline.

*May Claude supply the contact or the timeline itself?*
The template says it may not. The placeholder for the contact's name and the placeholder for the timeframe both end with the words "ask the advisor, don't invent," and the timeline field is further labeled an "advisor-provided timeframe."

*Is the point of contact the same as the advisor named in the header?*
The template treats them as separate fields. The advisor's name sits in the header beside the date, while the contact's name has its own placeholder in section 3, which Claude is told to fill by asking the advisor.